`client.messages.batches.list()`, like the other list methods of the Claude API, is paginated. In the Anthropic TypeScript SDK you can place the call directly in a `for await ... of` loop. The loop yields items from all pages, and the SDK requests further pages on its own whenever they are needed.

```typescript
const client = new Anthropic();

for await (const messageBatch of client.messages.batches.list({ limit: 20 })) {
  console.log(messageBatch);
}
```

No paging code appears in the loop body, which simply receives one message batch after another.